**I heard AppFolio's first generative AI effort lost users because it was slow, and a Claude model helped turn that around. True?**

That matches Anthropic's case study on AppFolio. Early in its generative AI work, the real estate software company saw adoption drop off because its initial solution had slow response times. Testing showed that response latency was hurting user engagement, so AppFolio turned to Claude 3 Haiku. The model was not the only change. Teddy Ho, Principal Product Manager at AppFolio, said Haiku was a big time saving and that, "paired with some changes on our infrastructure, we really made a big revamp in the experience particularly when it comes to latency." His summary of the result was, "We almost tripled our adoption."